A victim advocate reads that a national hotline built its chat channel with AI help. Before mentioning the channel at a training session, she wants to know whether what a survivor types goes to the AI, and what happens if someone types where they live.

According to William Bondurant, CTO of RAINN (the Rape, Abuse & Incest National Network), the survivor's message is never sent to or stored by Claude. Claude Code helped RAINN's engineers build the pipeline, but the redaction runs entirely in RAINN's own system. That pipeline, part of RAINN's Signal integration, redacts personal details in real time and keeps messages from being logged or stored. Bondurant's example: if a survivor writes "I live at 123 Maple Lane," RAINN has to redact and wipe it so that it is not transmitted, logged or stored. He said Claude Code let RAINN build to its anonymity and confidentiality standards without compromising them.